A video-processing company restricted its Claude organization to a list of known network addresses. The next day some agent sessions sit paused, others never leave the queue, and the emergency stop script fails.

These symptoms match addresses missing from IP allowlisting (beta), which makes covered endpoints reject requests from unlisted addresses. For Claude Managed Agents (beta), it works only on the first-party Claude API. Three groups of addresses are easy to overlook:

- **Servers that send tool results or approvals.** Without them on the list, sessions waiting for those messages stay paused.
- **Self-hosted sandbox workers and the sandboxes they launch.** When these are missing, sessions can stay queued or stop making progress.
- **People and scripts that stop an agent.** Left out, they cannot interrupt a session, so it keeps running.

An organization admin should add the public IPv4 and IPv6 addresses or ranges for all three groups.